`mid-conversation-tool-changes-2026-07-01` is one of two beta headers for changing tools during a Claude Fable 5.2 conversation by way of a `role: "system"` message. It works for changes that name a tool by reference, on the platforms that support this header. The other header is `inline-tools-2026-09-15`, which is the one to send on the Claude API, Claude Platform on AWS, Claude Models on Google Cloud (Anthropic managed), and Microsoft Foundry.